A yes/no question gains nothing from a visual mockup, while a choice between color palettes or layouts does. Claude follows that distinction in the Claude Agent SDK's AskUserQuestion HTML previews demo, attaching HTML to the options that benefit and omitting it for yes/no questions and plain text picks. Because a preview may be missing, the React client in this TypeScript demo of the `AskUserQuestion` tool handles both cases, showing either a card with a preview box or just label plus description.